Open questions, exit criteria and the sign-off stay marked as waiting for a person in the proof produced by Claude Code's Code Modernization plugin, which does not tick them on anyone's behalf. Past results are not reused either: a module's verdict from a previous run is not kept, and each run calculates it afresh from the evidence available at that moment.